**`get_screenshot` for cryptic field names**

`get_screenshot` is an action of the `interact` tool used by `/pdf-viewer:fill-form` in Anthropic's PDF Viewer plugin. If a PDF's field names are cryptic, like `Text1` or `Field_7`, the command tells Claude to take a screenshot of each page that has fields:

```
interact → get_screenshot
```

Claude is then to read the visual labels next to each field's bounding box, work out what each field is, and fill it by name.